*"We're adding the MCP connector and context editing to our Java service. I searched `com.anthropic.models.messages` for anything with 'Mcp' or 'ContextManagement' and didn't find the classes I needed. Does the SDK have them?"*

It does, in a different package. Both features use the beta endpoint, `client.beta().messages()`, and the Claude API Java SDK keeps beta-endpoint types in `com.anthropic.models.beta.messages`:

```java
import com.anthropic.models.beta.messages.BetaContextManagementConfig;
import com.anthropic.models.beta.messages.BetaMcpToolset;
import com.anthropic.models.beta.messages.BetaMessage;
import com.anthropic.models.beta.messages.BetaRequestMcpServerUrlDefinition;
import com.anthropic.models.beta.messages.BetaStopReason;
import com.anthropic.models.beta.messages.MessageCreateParams;
```

The `BetaTool*` classes are there too. Note the last import: `MessageCreateParams` has no `Beta` prefix in this package, so only the import line distinguishes it from the non-beta class of the same name.